**Q: Our knowledge base is mostly markdown, with some plain .txt files mixed in. Can I split everything at the headers?**

Split the consistently formatted markdown that way, but not the plain text. This method is structure-based chunking: for a RAG (Retrieval Augmented Generation) pipeline, you split on structural elements such as markdown headers, so the chunks line up with the document's natural organization. The Claude Academy course "Claude with Amazon Bedrock" shows a report split at its headers into three chunks: an opening line, Medical Research, and Software Engineering. On consistently formatted documents, the results are excellent.

The catch is that it requires guarantees about document structure. It won't work reliably with plain text files or with inconsistently formatted documents. For those, character-based chunking, which cuts by character count, works with any document type.